**Pre-flight checklist: before calling `sessions.create()` in Claude Managed Agents**

A session is a stateful run of a pre-created agent inside an environment. Some of its settings can only be chosen in the create request, so go through these questions first.

1. **Could this session ever need a spending cap?** If the answer is "maybe", pass `budget` now. A session created without one can never receive one. A budget that exists from the start stays flexible, because an update can change or remove it.

2. **Should the agent keep working while tools run?** Passing `async_tools: { type: "enabled" }` allows the agent to continue working and to read messages while its tool calls are in progress. Leaving the field out means off, and it cannot be switched on afterward because it is create-only. Confirm that the client code is ready, since enabling it changes how the client answers calls.

3. **Does the agent need a memory store?** The `resources` array takes files, GitHub repos and memory stores, and attaches them to the container (the isolated instance where tools execute) at startup. Memory stores must be listed there at creation. `resources.add()` will not attach them later.

4. **Does the agent need credentials from a vault?** `vault_ids` is create-only as well.

| Setting | After creation |
|---|---|
| `budget` | Change or remove; never add |
| `async_tools` | Create-only |
| Memory store in `resources` | Not addable with `resources.add()` |
| `vault_ids` | Update requests that set it are rejected |

By contrast, `title` and `metadata` can be updated on an existing session, so they need no advance decision.